Large exports from Google Search Console are a stated use for one auditing skill in the Claude marketplace. The audit applies to a bulk-export dataset for which authorization is already in place, and it looks at daily partitions, missing exports, cost-safe query planning and table grain, which is the level of detail that one row represents. This skill ships in the plugin GSC (Search Console) Optimizer - Automations.app under the name `gsc-api-bulk-export-contract`.